"How to integrate Claude into your daily life" was a session at Code w/ Claude 2026 Tokyo. Yuta Hayashi of Determinant, Inc. was the speaker, and the talk was presented in Japanese. The agenda placed it on the Builder stage from 11:30 to 12:00 Japan Standard Time (JST), among the morning sessions. Founder stage talks ran in parallel with the Builder stage that day.